**How can I tell what a task update actually did?**

*I'm adding an activity feed to my Python Agent SDK app, with lines like "task moved from pending to in progress." Do I need to remember each task's previous state myself?*

For status transitions, the `TaskUpdate` output already has it. Its `statusChange` key is either a dict with `from` and `to` strings or `None`, so test for it before reading. The remaining keys are `success` (a bool), `taskId`, `updatedFields` (a list naming the fields that changed), and `error` (a string or `None`). With the tool's result dict in `output`:

```python
change = output.get("statusChange")
if output["success"] and change:
    print(output["taskId"], change["from"], "->", change["to"])
```